**Q: Someone asked me to approve a Claude Code mod. Can I find out what it does without actually running it?**

Yes. A mod is a plugin that runs code inside Claude Code, and `claude plugin validate` describes that code without running it. In your shell, point the command at the plugin's directory:

```bash
claude plugin validate ./some-mod
```

Two kinds of lines matter in the output:

```text
  ❯ ./register.js hooks: session.start, tool.call, ui.render{component=Pane} (default matcher key: plugin)
  ❯ ./register.js calls: $.fs.read, $.http.fetch, $.store.set, $.ui.open
```

The `hooks:` lines list the events the mod receives. The `calls:` lines list the methods of the mods API, written `$` in code, that the mod calls. Use Claude Code v2.1.323 or later, and don't approve a mod that fails the command.